The Claude Cookbook tutorial on prompt caching, published August 14, 2024, commented on answer quality as well as speed. Prompt caching is the Claude API feature that stores prompt context for reuse across requests. In the tutorial's four-turn conversation with `claude-sonnet-4-5` about Pride and Prejudice, the answers given after the initial cache setup, when the prompt was read from the cache, were reported to keep the same level of quality.